Three weeks of work on a hotel booking feature are about to go up for review. Nadia's branch adds tests, error handling, comments and new data structures, and she wants all of it examined without making five separate requests.

The PR Review Toolkit plugin handles a comprehensive review when the user asks for multiple aspects in one message:

```
"I'm ready to create this PR. Please:
1. Review test coverage
2. Check for silent failures
3. Verify code comments are accurate
4. Review any new types
5. General code review"
```

According to the plugin's README, a request like this triggers all relevant agents to analyze different aspects of the PR. The plugin has six specialized agents, each covering one area of code quality, so a single message can bring several of them onto Nadia's change.